Waiting on an open connection, a hot-air balloon operator's booking service expects Claude to pause, fetch the forecast through the operator's function, and then finish its sentence in the same reply. The finished sentence never comes.

The Claude Messages API works one message at a time: a call takes a conversation and returns Claude's next message. When that next message is a tool call, meaning a request to run one of the developer's functions, the first exchange is over. A question that needs one tool call is therefore answered across two requests.

The operator's own code is responsible for the second one. It reads the tool call from the first response, runs the forecast function, and builds a new request from that response plus the function's result. In a worked exchange with `claude-opus-5-6`, the first response asks for `get_weather` and the second contains the packing advice.